`DELETE /v1/organizations/rbac_groups/{rbac_group_id}` deletes a Claude Enterprise group through the Admin API. The Enterprise Admin API key needs the `write:rbac_groups` scope, and the response holds the group's `id` with `type: "rbac_group_deleted"`. A group provisioned by an identity provider (`source_type: "scim"`) returns 400 instead. The Python SDK exposes the endpoint as `client.beta.organization.rbac_groups.delete`:

```python
client = anthropic.Anthropic()

deleted_group = client.beta.organization.rbac_groups.delete(
    "rbac_group_01UvWxYzAbCdEfGhIjKlMn"
)

print(f"id: {deleted_group.id}")
```